To learn why a variant's score dropped in a Claude Platform eval, a developer needs to see whether the answer was wrong, badly formatted or too long. A single blended number hides that. Scoring each independent property as its own metric, as in `{correct, formatted, concise}`, exposes it, and also improves reproducibility and makes calibration easier. A model-based grader should preferably be called separately for each property. This approach is known as using atomic checks over holistic scores.